More output from engineering teams, junior engineers who begin from the house standard, and controls around Claude that the security team is able to inspect: these are the results Anthropic claims for an investment firm's engineering, data, and security functions when they work with Claude. The claim is made in Anthropic's guide "The AI investment firm" as the outcome of its back-office chapter.